**`cli-diagnostics-log.txt` and Auto mode test results**

`cli-diagnostics-log.txt` is the file in Claude Desktop's diagnostic report that holds the result of an Auto mode check test on an LLM gateway. To get it, go to **Help > Troubleshooting > Generate Diagnostic Report** right after the test and select **Export to file**. Open the log inside the saved `.zip` and find the lines whose `event` is `cli_api_auto_mode_server_check`. Every session on the device writes to this log, so read only lines with a `timestamp` later than the UTC time you noted before the test.